`OTEL_*` environment variables, the ones tied to OpenTelemetry (OTEL), are no longer inherited by Claude Code's subprocesses as of version 2.1.128. The change covers Bash, hooks, MCP and LSP subprocesses. As a result, an OTEL-instrumented app run through the Bash tool no longer picks up the OTLP endpoint that the Claude Code CLI itself uses.